**Q: My Claude API agent makes a long chain of tool calls and I wait on every one. How can I cut that down?**

Match the lever to the pattern of calls. If every task starts with the same lookup, prefetch it so the agent doesn't spend a call on it. For long results, return bigger pages. When a run of calls ends in a sum, a filter or a count, use programmatic tool calling. Independent lookups can go to subagents running on a smaller model. One caution if users judge you on the first token: in the Claude Cookbook's latency eval on 5.5 models (November 2, 2026), prefetching made the first call think and delayed that token.